**Q: Where does the list of subagents actually go? I tried passing a bare array as `multiagent` when creating a Claude Managed Agents agent in Python.**

`multiagent` is an object, and the list sits one level down. On `client.beta.agents.create` (beta) it carries the type string `multiagent_20261001` plus two sub-objects:

```python
multiagent={
    "type": "multiagent_20261001",
    "subagents": {"type": "enabled", "predefined_agents": [{"type": "self"}]},
    "workflows": {"type": "enabled"},
},
```

`subagents` holds the roster, meaning the agents the coordinator can delegate to, under `predefined_agents`. Here the only entry is `{"type": "self"}`, which allows copies of the coordinator. `workflows` is the switch for dynamic workflows, whose runs handle work with many pieces, such as hundreds of documents, better than a roster does. The Python SDK adds the `managed-agents-2026-04-01` beta header for you, and multiagent needs no further header.